**Where the city name is in a streamed weather call**

Take a `get_weather` tool with a required `city` parameter, called in a streaming Claude Messages API request. The first event for the `tool_use` block, `content_block_start`, shows `input: {}` with no city in it. Nothing has been lost, because the empty object only holds a place. The city arrives later, as JSON text split across one string fragment after another. Each fragment sits in the `partial_json` field of an `input_json_delta` event, and a client must read those events to learn what input the tool call has.